An IT administrator at a design agency uses a Go script to control how Claude plugins are installed for her organization. After she upgrades the SDK, the call that writes a plugin's installation setting no longer compiles.

A rename is behind it. Version 2.22.0 of the Anthropic Go SDK, released on 2026-12-14, added support for plugins and plugin marketplaces outside beta. In the SDK libraries and the CLI, the beta method and command that write a plugin's installation setting were renamed from set to update, the name they have outside beta. She switches her call to the update method.

The release also made the beta plugins methods stop sending the `ce-plugins-2026-09-01` beta header, which the API no longer needs. Since plugins are now supported outside beta, she can move the script off the beta methods altogether.